# How the Claude Desktop allowlist treats extensions that are already installed

A desktop extension is a local MCP server, packaged as an `.mcpb` file, that a member installs in Claude Desktop. On Team and Enterprise plans, an organization can turn on an allowlist that limits which extensions members can install. The allowlist also reaches extensions that members installed earlier, because Claude Desktop compares what is installed with the list.

The result depends on whether the extension is listed and on how it was installed. An extension that is on the list and came from the directory continues to work for as long as Claude Desktop can check it with claude.ai. Claude Desktop turns off two other kinds: directory extensions missing from the list, and anything installed from an `.mcpb` file. The affected member gets an **Extensions Disabled** dialog, and the extension is labeled **Disabled** and **Not allowed in your current organization.**

Adding an extension to the list afterward helps these two groups differently. A copy installed from the directory comes back on at the next allowlist check, and the member does not reinstall it. A copy installed from an `.mcpb` file does not return that way, so the member has to install the extension again from the directory.

The allowlist has limits. It offers no protection against an individual who tampers with local MCP file contents after installation, and it should not be the only thing controlling what runs on a computer. To switch extensions off on a particular machine, an IT administrator sets a device key, which is a setting installed by the organization's device management tool.